**Briefing for administrators: Claude Design access, defaults, and usage**

**Plan coverage.** Claude Design is Anthropic's product for generating on-brand visuals. It comes with every Claude plan, including Free, as do Claude Slides, Claude Docs, Claude Whiteboards, and Claude Sheets. The last two are rolling out now and may not be visible yet. Boards can't be shared by link or invite on the Free plan. Claude Data is added on paid plans, and Claude Motion is added on Team and Enterprise.

**Default settings.** Claude Design, Claude Slides, Claude Docs, and Claude Data are on by default today. Starting January 6, 2027, Claude Sheets, Claude Whiteboards, and Claude Motion will also be on by default, and admins can enable them earlier or keep them off.

**Exceptions.** Three kinds of organization are treated differently: those that are HIPAA-enabled, those with organization-wide zero data retention (ZDR), and those using customer-managed encryption keys (CMEK). For them nothing turns on by default, and some types aren't available. Claude Whiteboards is also unavailable under K-12 terms or a hybrid deployment.

**Brand control.** For larger teams, an admin role can approve one standard design system and lock down edits. Locking a team to that single approved system helps keep designs on brand and in line with company guidelines no matter who the user is.

**Usage.** Artifacts, a category that includes work made with Claude Design, Claude Slides, and Claude Docs, count toward a plan's usage limits like the rest of a person's work with Claude. A larger request, such as a full deck or design, uses more of the limit than a typical message does.